The test suite for a crossword clue generator includes a case that waits for a particular rejection, and the rejection never comes. The retried request simply succeeds. The developer had expected status 400 with `cannot be redeemed from a sandbox with restricted network access; retry without it`.

Her code runs in a `limited` cloud sandbox on Claude Managed Agents, in beta under the header `managed-agents-2026-04-01`. A Messages API request that redeems a fallback credit from such a sandbox can return that 400. Her requests use best-effort mode, though, and in best-effort mode the Claude API does not return this error.

She should note the cost: in best-effort mode, a retry without an appended assistant message runs at the normal price. Her test should stop expecting the 400 in this mode. To deal with the restriction on redeeming the credit, she moves the call out of the sandbox.